The review process of the Anthropic SDK for Rust is stated as a single rule in its contributing guide: "All pull requests require review from at least one maintainer before merging." The rule covers every pull request opened against the GitHub repository anthropics/anthropic-sdk-rust, and the guide lists no exceptions to it.